Before counting on either benefit of an approval, a company using Claude through a software vendor can put three questions to that vendor. Does it support Enterprise Frontier Safeguards (EFS, in beta)? Does it have Legacy zero data retention (Legacy ZDR)? Has it completed its own steps with Anthropic? The first answer governs EFS. The other two must both be yes for the data retention exemption, which doesn't extend to Cyber Verification Program requests. Both benefits cover internal use only and come from Anthropic approving an application made from the vendor's link.